**We've got a bunch of apps our support folks touch every day. Should I give Claude a separate integration for each one, or is there a smarter pattern?**

Workato's experience points to grouping by business function. In Anthropic's case study, Workato found it particularly effective to build specialized MCP servers, the connections through which Claude reaches business data, for a specific function or role. Its example is a Customer Success MCP server that efficiently accesses four linked applications. According to the case study, this approach maximizes Claude's performance while minimizing token usage. It avoids the alternative of loading many application-specific integrations, which can overwhelm Claude's context window. Workato built such role-specific servers internally and says it sees the same patterns among its customers.